**Can I estimate regional Claude costs on Amazon Bedrock by multiplying Anthropic's prices by 1.1?**

Don't rely on that; use Bedrock's own price list. Anthropic's 1.1x data residency multiplier, the premium for US-only inference on Claude 4.6 and later models, isn't the pricing rule on partner-operated platforms. Amazon Bedrock and Claude Models on Google Cloud (Google managed) both have independent regional pricing. The 1.1x multiplier does apply on:

- the first-party Claude API
- Claude Platform on AWS
- Claude Models on Google Cloud (Anthropic managed)
- Claude in Microsoft Foundry, for deployments that use the US Data Zone Standard deployment type

Claude Platform on AWS and Amazon Bedrock are separate offerings, and only the first follows Anthropic's multiplier.